**The channel decides how the item is filled in (Zoom Contact Center iOS SDK)**

Not every channel in the Zoom Contact Center iOS SDK is set up with the same field. Once an app has chosen its channel type, that choice determines the value it populates next, before getting the service instance. The contact-center skill of the Zoom plugin for Claude, published in `anthropics/knowledge-work-plugins`, words the step as "Populate `entryId` or `apiKey` depending on channel." The object receiving either value is the `ZoomCCItem` built at the beginning of service initialization.